Marcus freezes whenever his contracts professor picks him to answer in front of the class. Rereading his notes has not helped, and he wants practice that makes him produce answers himself.

The law-student plugin in Anthropic's Claude for Legal repository includes three drilling commands:

```
/law-student:socratic-drill
/law-student:cold-call-prep
/law-student:flashcards
```

In the Socratic drill, the plugin asks, the student answers, and the plugin pushes back. The cold-call command targets Marcus's classroom problem most directly, because it predicts the professor's questions and drills them. The flashcards command either generates flashcards or drills them, Leitner-style.

The night before class, Marcus might run `/law-student:cold-call-prep` for the likely questions and turn to `/law-student:socratic-drill` when he wants his answers challenged.